The context window of Claude Opus 5.6 is 1M tokens, which corresponds to roughly 555k words or 2.5M Unicode characters. Those estimates are for the current tokenizer, introduced with Claude Opus 4.7. Claude models from before that tokenizer fit more text into the same token count, at about 750k words per 1M tokens. A companion estimate puts 200k tokens at roughly 150k words, the same words-per-token ratio as the 750k figure. All of these numbers are approximations.